**How Mercari moved from Human-in-the-Loop to Human-on-the-Loop**

To shift from Human-in-the-Loop to Human-on-the-Loop, Mercari built Agent-Spec Driven Development (ASDD) along with an Agent Harness. The account of how the company built them came from Yu Nakai, speaking at Code w/ Claude 2026. Nakai's session carried the title "Toward human-on-the-loop: How Mercari is transforming our software development into AI-native."